**The three signals for iterating on an Agent Skill**

Failed assertions, human feedback and execution transcripts are the three signals available once an Agent Skill's eval outputs have been graded and reviewed. Failed assertions (verifiable checks the output did not meet) point to specific gaps: a missing step, an unclear instruction, or a case the skill doesn't handle. Human feedback points to broader quality issues, such as a wrong approach, poor structure, or a technically correct but unhelpful result. Execution transcripts, the full logs of what the model did, reveal why things went wrong.